**Our harness trims old tool results to save tokens. Claude Haiku 4.5 never complained, so Claude Haiku 5.5 should be just as relaxed, right?**

No. Claude Haiku 5.5 runs the preserved-thinking prefix check, which tests whether the conversation before a replayed thinking block is unchanged. Claude Haiku 4.5 doesn't run it, so a harness that never had trouble there can fail after the move. As observed on 2026-10-14, an edited history sent to Claude Haiku 5.5 gave one of three results, depending on `prefix_mismatch_behavior`. In `"error"` mode it was a 400. In `"drop_block"` mode the affected thinking was dropped with reason `prefix_binding_mismatch`. With the field unset, the response carried a `thinking_mismatch_allowed` entry. Trimming earlier tool results changes the history, so check that code path before you switch.